At an architecture firm on Claude's Team plan, three designers tried to link their company mail and files to Claude on Monday morning. Each one got an error while signing in, and the tickets landed with Devin in IT.

Work or school accounts can't use Claude's Microsoft 365 connector until admin setup is done, and Devin has two things to check. First, a Microsoft Entra Global Administrator must grant a one-time, tenant-wide consent. This is required in every tenant, whatever the Claude plan, and without it users see an error during authentication. Second, on Team and Enterprise plans, the Owner or Primary Owner of the Claude organization must enable Microsoft 365 for the organization. Since the firm is on Team, both steps apply before the designers try again.